An auction site's engineer deleted `egress-ca.key` long ago and fears that renewal is impossible as the 825-day certificate runs out. For the egress gateway of self-hosted Claude Managed Agents on Kubernetes, that file isn't needed, because renewal creates a new certificate authority and gateway key.

While no session runs, he repeats the whole creation step with OpenSSL 3.0 or later, ending each of the four `kubectl create` lines with `--dry-run=client -o yaml | kubectl apply -f -`. He then restarts the servers and the gateway:

```bash
(umask 077 && openssl req -x509 -newkey ec -pkeyopt ec_paramgen_curve:P-384 -pkeyopt ec_param_enc:named_curve -nodes -days 825 \
  -subj "/CN=cma-server egress gateway" \
  -addext "basicConstraints=critical,CA:TRUE,pathlen:0" \
  -addext "keyUsage=critical,keyCertSign,cRLSign" \
  -addext "subjectKeyIdentifier=hash" \
  -keyout egress-ca.key -out egress-ca.crt)
kubectl -n cma create secret tls cma-egress-ca --cert=egress-ca.crt --key=egress-ca.key --dry-run=client -o yaml | kubectl apply -f -
kubectl -n cma-server create configmap cma-egress-ca --from-file=ca.crt=egress-ca.crt --dry-run=client -o yaml | kubectl apply -f -
GATEWAY_KEY=$(openssl rand -hex 32)
printf %s "$GATEWAY_KEY" | kubectl -n cma create secret generic cma-egress-gateway-key --from-file=gateway-key=/dev/stdin --dry-run=client -o yaml | kubectl apply -f -
printf %s "$GATEWAY_KEY" | kubectl -n cma-server create secret generic cma-egress-gateway-key --from-file=gateway-key=/dev/stdin --dry-run=client -o yaml | kubectl apply -f -
unset GATEWAY_KEY

kubectl -n cma-server rollout restart deployment -l anthropic.com/role=server
kubectl -n cma rollout restart deployment/cma-egress
```

He deletes the new `egress-ca.key` too, since anyone holding it can impersonate any website to the sandboxes.